**Total beginner here. I don't even have an API key for Claude yet. Is there an Anthropic course that starts from zero?**

Start with "Anthropic API fundamentals," the first of the five courses in Anthropic's anthropics/courses repository on GitHub. It teaches the essentials of working with the Claude SDK, and getting an API key is one of the topics it covers. The README also names working with model parameters, writing multimodal prompts and streaming responses among the subjects, and it ends that list with "etc.," so those four are examples of the content. In Anthropic's suggested order, this course comes first, followed by the Prompt engineering interactive tutorial.